A run with no tool calls at all leaves nothing to divide by, so Python code that measures Claude's parallel tool use needs a fallback of 0.0. The rest of the pattern filters the saved Claude API responses, totals their `tool_use` blocks, and divides by `len(tool_call_messages)`. The outcome is stored in `avg_tools_per_message`, which should exceed 1.0 when calls are parallel.

```python
messages = []  # fill with Message objects from client.messages.create

tool_call_messages = [msg for msg in messages if any(block.type == "tool_use" for block in msg.content)]
total_tool_calls = sum(
    len([block for block in msg.content if block.type == "tool_use"])
    for msg in tool_call_messages
)
avg_tools_per_message = (
    total_tool_calls / len(tool_call_messages) if tool_call_messages else 0.0
)
print(f"Average tools per message: {avg_tools_per_message}")
```